**System message placement and Claude Opus 5.6**

A system message positioned directly after tool results needs some care on Claude Opus 5.6. The model might ignore text in that spot, a decision or a handoff note being typical cases. The remedy is in the wording: begin the system message with a line that introduces what follows, and then give the text itself. Nothing fails at the API level here, since this behavior can show up even though every Messages API request succeeds.